**On `bedrock-runtime`, is the `global.` part mandatory for Haiku 5.5?**

No. Amazon Bedrock's `bedrock-runtime` endpoint lets you put a regional prefix where `global.` sits, and that holds for both Claude Haiku 5.5 and Claude Haiku 4.5. With the global prefix, the two IDs are:

```text
Claude Haiku 4.5: global.anthropic.claude-haiku-4-5-20251001-v1:0
Claude Haiku 5.5: global.anthropic.claude-haiku-5-5
```

The newer ID ends at `claude-haiku-5-5`, with neither the date nor the `-v1:0` that the Claude Haiku 4.5 ID carries. When you use a regional prefix, check AWS's model card for Claude Haiku 5.5, which gives the regions where each Amazon Bedrock endpoint serves the model. These strings are specific to `bedrock-runtime`; the `bedrock-mantle` endpoint has its own IDs.